**tres-tx-story: arrow x coordinates**

In the TRES Finance plugin for Claude Code, the tres-tx-story skill fixes the horizontal coordinates of every arrow in its transaction flow diagram. Outflow arrows go from the left wallet to the contract, inflow arrows go from the contract to the right wallet, and the gas arrow points down. The skill says the x values are derived from the node edges and must not be adjusted, because they guarantee that labels fall in the clear gap between nodes. Here `node_centre_y` is the nodes' vertical centre.

```
Arrow x coordinates:
  Outflow (left→centre): x1=136, x2=246   midpoint_x=191
  Inflow (centre→right): x1=410, x2=504   midpoint_x=457
  Gas (downward):        x1=x2=90, y1=node_centre_y+46
```